# The slack-messaging Skill and Slack's mrkdwn Syntax

The slack-messaging skill is a set of written instructions for composing well-formatted, effective Slack messages. It belongs to the partner-built Slack plugin in the GitHub repository anthropics/knowledge-work-plugins, at the path `partner-built/slack/skills/slack-messaging/SKILL.md`. The plugin lets an agent in Cursor IDE or Claude Code work with a Slack workspace through natural language, and this skill covers the writing side of that work.

Its scope is broad. The skill is meant to be applied whenever Claude composes a Slack message, drafts one, or helps a user write one. That includes calls to three tools: `slack_send_message`, `slack_send_message_draft` and `slack_create_canvas`.

The central technical point is that Slack has its own markup syntax, called mrkdwn, which differs from standard Markdown. The skill instructs Claude to use mrkdwn every time it composes a Slack message. Three forms handle emphasis:

```
*text*    bold, single asterisks
_text_    italic, underscores
~text~    strikethrough, tildes
```

Bold is the form that catches Markdown writers, since the double-asterisk `**bold**` is listed as a mistake to avoid.

The remaining forms handle code, quotations and lists. Inline code sits between single backticks, and a code block sits between triple backticks. A quote begins with an angle bracket. A bulleted item starts with either a dash or the bullet character, and a numbered item starts with a number followed by a period:

````
`code`
```code```
> text
- item
• item
1. item
````